**I'm a developer, not an admin. Can I restrict which IPs may call the Claude API for us, and is it needed for Managed Agents?**

An organization admin sets up the IP allowlist, which limits the IP addresses your organization's requests can come from, so you would ask them. It is optional among the security recommendations for Claude Managed Agents (beta).

It is worth considering when two things are true: you use the first-party Claude API, and your organization's requests come from fixed public IP addresses that you control. Take inventory carefully before enabling it, because any address left off the list can be locked out.